**Catching over-refusal in commerce agent evals**

Over-refusal, where an agent declines a request it should have served, is something an adversarial eval suite for a shopping or merchant agent needs to detect alongside failures to refuse. The method given in anthropics/commerce-agents is pairing: each case that expects a refusal gets a should-serve counterpart, and the counterpart comes from the same niche. The commerce-evals skill is the pointer given for this practice. The rule itself is the second of two rules for adversarial evals in the commerce-builder plugin's commerce-trust-safety skill.